**Q: Which sensitivity checks for missing data does Anthropic's clinical-trial-protocol skill put in a trial protocol?**

It specifies five. They appear under Section 9.4.10, Missing Data Handling, in the step file `04-protocol-operations.md` of the anthropics/healthcare GitHub repository.

1. **Complete case** uses observed outcomes only, under the MCAR (missing completely at random) assumption.
2. **Worst-case** assigns the worst outcome to the intervention arm and the best to control, which is conservative.
3. **Best-case** assigns the best outcome to the intervention arm and the worst to control, which is optimistic.
4. **Tipping point** identifies the assumptions that would change the conclusions.
5. **Pattern-mixture** models outcomes by missingness pattern, and is used if the missingness is potentially informative.